Nobody being able to view or clear an attestation does not mean that the data is gone. An organization in claude.ai can be in a state where its recorded positions on security controls, along with their written comments, cannot be seen or cleared on the page while Anthropic continues to store both fields and comments. That state occurs while Security posture is turned off or is not available to the organization.